The dcf-model skill, part of the model-builder plugin in Anthropic's financial-services GitHub repository, guides Claude in building discounted cash flow (DCF) valuation models in Excel. Its rule for sensitivity tables, the grids that show implied share price under different pairs of assumptions, is that every cell holds a formula recalculating the full DCF for that cell's specific combination of assumptions. Approximations, placeholder notes and empty cells are all listed as wrong patterns that the skill rejects.